A help desk engineer is submitting 400 support tickets to Claude in one go and planned to label each request with the ticket's subject line, such as "Can't log in / urgent!". Several tickets share that subject.

In a Message Batch, which sends many requests to the Claude API together, the label is the `custom_id`, and it comes back with each result. Subject lines break its rules. A `custom_id` must be unique within the batch, 1 to 64 characters long, and made only of letters, numbers, hyphens and underscores. Spaces, slashes, apostrophes and exclamation marks are not allowed, and repeated subjects fail the uniqueness rule.

Any ID that meets those rules works, but the easiest choice is the ticket's own ID, such as `tkt-20931`. Since batch results arrive in any order, an ID like that points each result straight to its ticket.